Several folders called `data` live on a zoo's general-purpose server, holding feeding schedules, camera uploads and the keys for a Claude connection that was just retired. One careless delete from the wrong directory would hit the wrong folder.

The last step in removing a Docker Compose install of a Claude Enterprise MCP tunnel is deleting its credentials, so that a new install doesn't use the certificate authority (CA) again. Work on the departing install only, and give the full path to protect other directories with that name:

```bash
sudo rm -r /path/to/mcp-tunnel/data
```

If the CA was moved because this was the first host and an added host took over, check that the CA is on the new first host before deleting `data/`. Backups of these credentials follow a separate condition: delete them when no install uses the CA.